The `CLAUDE.md` of `anthropic-sdk-typescript` instructs contributors to "Send what the caller passed": no hoisting, merging, reordering, defaulting or dropping of parts of a request the caller built. Validation belongs to the API, which rejects media types, lengths and formats it doesn't support and gives the caller an actionable error. A client-side check is meant for something the API never sees, such as the size of a local file. If the client needs a cap for its own safety, that cap is made configurable.